"I pasted in this term's grades and the analysis looked plausible," a school administrator tells a colleague, "but how would I know if it was wrong?" She wouldn't, because she has never analyzed this term's data herself.

The delegation diligence loop, a testing method from Claude Academy's Claude 101 course, solves this with a test case built from past work. A test case has two parts: the raw, messy data as it was before the analysis, and the results you already got without AI. You need the right answers in order to judge whether the AI can arrive at them.

So the administrator sets this term aside and digs out last term's original spreadsheet together with the report she wrote from it. She gives Claude the raw spreadsheet, keeps her report as the answer key, and checks Claude's responses against it.